An operations engineer named Tomás keeps a spreadsheet of the secrets his agents rely on, and he keeps pasting two similar-looking IDs into the wrong columns. Both come from one response: the object returned when he creates a vault credential with the Claude API's Managed Agents beta (`POST /v1/vaults/{vault_id}/credentials`).

The prefixes tell them apart. The credential's own unique `id` starts with `vcrd_`, as in `vcrd_011CZkZEMt8gZan2iYPQfSkw`. The `vault_id` field names the vault that the credential belongs to, and in the example response that ID starts with `vlt_`: `vlt_011CZkZDLs7fYzm1hXNPeRjv`. The object also labels itself with `"type": "vault_credential"`, so a script can confirm what kind of object it is holding before filing it.

Tomás can replace his copy-and-paste routine with a script that writes `id` into the credential column and `vault_id` into the parent vault column.